**Reviewing a teammate's Skill before it ships on the Claude API. Step one in `SKILL.md` downloads a template from our server, step two installs a parsing package. Any red flags?**

Both steps are problems. On the Claude API, Agent Skills execute in a sandboxed container belonging to the code execution tool, and that container permits neither network access nor runtime package installation. The download has no network to use, and the install step isn't allowed.

For the template, bundle the file in the Skill's directory next to `SKILL.md`. Skills can carry templates and other resources, and those files consume no context until Claude reads them. For the parser, rework the script so that it doesn't rely on installing anything while it runs.